**Why a Claude Code plugin's version looks like a commit SHA**

A 12-character commit SHA in place of a version number means that no `version` field was set in the plugin's manifest or its marketplace entry, so Claude Code took the version from the source's commit. That fallback applies to the `github`, `url` and `git-subdir` source types, and an extra hash of the subdirectory path in the version points to `git-subdir`. A commit SHA of the installed directory serves the same role for relative-path plugins inside a Git-hosted marketplace.